Before her team activates a bucket registered with the Claude API, a technical writer at a manufacturing company is drafting a troubleshooting runbook. She wants to know what kinds of verification failure it may have to cover.

The Claude API's External Storage beta reports each failure in a `BetaExternalStorageFailedCheck` object, whose `check` field names the check that failed. The API lists 36 values for that field. Among them are `already_registered`, `assume_role`, `bucket_empty`, `bucket_policy`, `default_encryption`, `kms_key_refused`, `lifecycle_rules`, `object_lock`, `ownership_enforced`, `public_access_block`, `region`, `replication` and `versioning`. There are also trust checks, such as `trust_ingest_role`, `trust_read_role` and `trust_verify_role`.

She can use these names as runbook headings. The list of 36 is not fixed, since new names may be added, so she also includes an entry for unfamiliar ones.